A finance director who is not a lawyer sees every item marked done and asks Claude for a memo stating that all conditions precedent (CPs) are satisfied.

That request meets the consequential-action gate in the closing-checklist skill of Anthropic's claude-for-legal corporate-legal plugin. Before producing a "ready to close / all CPs satisfied" certification or closing memo, Claude is told to read `## Who's using this` in this file:

```
~/.claude/plugins/config/claude-for-legal/corporate-legal/CLAUDE.md
```

If the Role there is **Non-lawyer**, Claude is to ask, "Have you reviewed this with an attorney?" It must not produce the final certification without an explicit yes. If the answer is no, the skill offers a brief to take to an attorney.

The gate is narrow. Status tracking and "what's blocking" reports do not require it, so the director can still update items and pull status reports freely.